As head of learning at an engineering firm, Helena wants a spreadsheet ranking staff by quiz score and hours studied in Claude Academy. She asks IT what the company's Claude organization can provide.

Claude Academy shows her part of that. For courses that count toward the organization, three groups can see learner data: the organization's owners, its admins, and members whose role includes the Analytics permission. They see the courses, each learner's email address or Claude account ID, the status, and the dates the learner enrolled, finished, and earned a badge.

They never see quiz scores, attempts, or time spent. Helena can report who completed what and when, provided her role qualifies, but the ranking she sketched isn't available.